**Q: When Claude for Manufacturing copies an existing model, what does it call the copy? And does it always have to be a separate document?**

The name depends on the skill calling the procedure in `adapt-prior-model.md`. For `design-space-explore`, the new document takes the variant's ID, traceable to its parameter set as `variant-generation.md` describes. For path B of `rfq-to-quote`, which adapts a prior part's model for a quote line, the pattern is the same as for a model built from a drawing:

```
<inquiry>_L<line>_<part>_R<rev>
```

On the second question, `design-space-explore` may use a clearly named configuration of the base model instead, where the engineer asked for one. Path B always uses a new document.